# The ELA Differentiation Pedagogy in k12-teacher-skills

Anthropic's k12-teacher-skills repository on GitHub holds the agent skills included with Claude for Teachers. One of them, `k12-lesson-differentiation`, turns an existing lesson into tiered versions for students who are below, at or above proficiency level. When the subject is ela (English language arts), the skill loads `references/ela.md`, the file that holds its ELA pedagogy. That file sets out eight differentiation rules and directs Claude to apply all of them to every differentiated lesson.

Rule R1 governs output structure. A finished job consists of one cohesive differentiation plan for the teacher, covering every level in a single document, and three student-ready materials. The student materials carry no teacher notes, look-fors or rationale. The reference singles out one pattern as a specific failure mode: three hybrid documents, one per level, each mixing teacher notes with student tasks.

Rule R2 concerns the standard and the scope of the literacy strands. Every tier must address the original standard, and every learning component stays in play across the tiers. An ELA lesson commonly weaves reading comprehension, vocabulary and writing together, and each strand that is present has to be addressed. For below-level students a strand is scaffolded, meaning supported, and is not dropped.

Rule R3 covers text access, and the reference calls it "the foundational ELA differentiation principle." All three tiers read the same grade-level text. The complexity of that text stays fixed, and what changes is how students gain access to it. The stated reasoning is that an easier text closes off grade-level engagement for below-level students when the aim is to build toward it.